# Worked example: restoring a personal setup after updating Claude Code

Priya updated to Claude Code 2.1.354 (December 21, 2026) on a plan other than Enterprise. She had Opus 5.5 saved to her account with a custom effort level and auto-compact window.

**The model changed.** Her session opened on Claude Opus 5.6, because the release moved saved Opus 5.5 and Sonnet 5.5 picks to 5.6. On Enterprise that move waited until an admin allowed it. Had she written a model ID in settings, it would have stayed.

**Her tuning was gone.** Effort started at medium on Opus 5.6 and Sonnet 5.6, and values saved for the 5.5 models did not carry over. She set them again:

```text
/effort
/autocompact
```

Later she adjusted effort with the newly added Shift+Up/Down (Ctrl+X then = or - in Apple Terminal). That shortcut would not have worked on the Claude apps gateway or on the Claude API with telemetry off, and on clouds it applied to the newest models only.

**Sonnet returned an error.** Her shell profile used `CLAUDE_CODE_EXTRA_BODY` to set thinking to `disabled`. Sonnet 5.6 rejects both `disabled` and `between_tools` there. She removed the setting. The other listed fix was pinning Sonnet 5.5, which accepts `between_tools`.

**She compared against the older Opus.** One command took her back:

```text
/model claude-opus-5-5
```

The default Opus had also changed to one that requires data retention, unless the organization is confirmed for zero data retention with it. The way to stay on Opus 5.5 is an environment variable:

```bash
export ANTHROPIC_DEFAULT_OPUS_MODEL=claude-opus-5-5
```